Three PubMed searches let a scientist compare a project's constraints with published experience. One looks at work that succeeded, asking what was held constant, what stayed open and whether the team changed course. Another looks for work that failed or stalled, which often surfaces in preprints or discussion sections, to see if excess constraints trapped it. The last reads method papers for how developers picked applications. Together they form Phase 9, the Literature Reality Check, in the Parameter Fixation Strategy reference of Anthropic's bio-research plugin.